**Windows ARM64, nested sessions and authentication commands in Claude Code**

Windows ARM64 machines gained a native Claude Code binary, identified as win32-arm64, in version 2.1.41. Starting one Claude Code session inside another is guarded against from that version too. For login, status and logout on the command line, 2.1.41 introduced three subcommands, named `claude auth login`, `claude auth status` and `claude auth logout`.